**What can I put in `service_tier` on a Claude Messages API request? My linter wants an enum.**

Your enum needs two members, because the parameter accepts exactly two strings:

* `"auto"`, the default, uses Priority Tier capacity if it is available and falls back to your other capacity if not.
* `"standard_only"` uses only standard tier capacity.

The parameter controls which service tiers the request may use. Priority Tier is the tier whose requests are prioritized over all others, and it is open only to organizations with an existing capacity commitment. Add a comment to the enum noting that Anthropic marks service tiers as legacy and that Priority Tier commitments are no longer sold.